# Pre-launch checklist: a tool-approval app on self-hosted Claude Managed Agents

An approval app lets a person confirm an agent's tool calls by sending `user.tool_confirmation` events to a session. Run these checks before you move such an app from the hosted Claude Managed Agents service to a self-hosted server.

- [ ] **Access is in place.** Your Anthropic account team handles requests for access to self-hosted Claude Managed Agents.

- [ ] **The SDK stays.** Routes, event stream, and error format match the hosted service, so one SDK works with either deployment.

- [ ] **"Approve all" sends separate requests.** On a self-hosted server, each tool confirmation needs a request of its own. Three approvals mean three requests, and two confirmations sent together return a `400` error.

- [ ] **Nothing else travels with a confirmation.** Pairing a `user.tool_confirmation` event with a message or a tool result also returns a `400` error. If the approver adds a message, send it in another request.

- [ ] **The exception is understood.** Sessions with async tools aren't subject to the one-confirmation limit.

- [ ] **Paused agents are handled.** A correctly formed confirmation still gets a `400` error while the agent is paused, and so do messages and new sessions. During the pause, the `status` of open sessions (`Status` in C# and Go) is an object instead of a string, which the app has to parse.

- [ ] **A worker polls every environment.** A self-hosted server starts sessions without one, and they stall silently at the first call that needs it. MCP and web tools run without a worker, so testing only those tools won't reveal that one is missing.